Turning transcripts into action items with LangChain is what Zoom's `zoom_rtms_langchain_sample` demonstrates. It is one of the official samples for meeting assistants built on Real-Time Media Streams (RTMS) in the repository list of the partner-built Zoom plugin for Claude, from Anthropic's `knowledge-work-plugins` repository. A starter kit for such an assistant is available as `rtms-meeting-assistant-starter-kit`. An RTMS-powered assistant also appears among the Zoom Apps SDK samples, under the name `arlo-meeting-assistant`.